**Server-managed `defaultMode` at session start**

A server-managed `defaultMode` gained a specific role in Claude Code 2.1.326 (November 16, 2026): sessions that start in auto mode by default were changed to take that value once settings load. They took Manual mode instead if settings failed with no stored copy and policy either failed or required it. The same release made terminal and VS Code sessions with no mode set start in auto mode, not Manual mode, when the organization's policy hadn't loaded.